An engineer building a contract-drafting assistant on Claude Opus 5.6 has to pick an output limit for the step that boils hours of discussion down to a summary. Some drafting sessions run at ordinary effort, and others are turned all the way up.

That step is on-demand compaction on the Claude API, in beta behind the `compact-2026-09-04` header: a request carrying `"compaction": {"type": "summarize"}` returns a summary block in place of a reply. Claude Opus 5.6 (`claude-opus-5-6`) produces long summaries, so two minimums apply on that model:

- In general, `max_tokens` should be 16,000 or more.
- When the effort level is `xhigh` or `max`, `max_tokens` should be 64,000 or more, and the response should be streamed.

These numbers matter because the limit covers thinking as well as the summary, and a call that reaches it returns no summary.